Ingrid administers software for an engineering company where dozens of staff signed up for Claude on their own with company email addresses. She has been asking them one by one to sort out those accounts.

Domain claiming does this at once, and it is supported on Claude Enterprise plans only. An Enterprise admin can claim all existing personal accounts on the organization's verified domain. Each affected person receives an email and an in-product notification with a deadline at least 30 days out, and chooses between bringing what they can into the Enterprise workspace or starting fresh.

If the organization has turned on HIPAA readiness or customer-managed encryption keys (CMEK), the notification and deadline still arrive, but bringing data isn't offered. Staff then export anything they want to keep before the deadline and start fresh. The export doesn't include original uploaded files.